**Q: A colleague told me that FHIR searches always come back 10 at a time unless you ask for more. Is that a fixed default?**

No, the number isn't fixed. According to the pagination reference in the fhir-developer skill of Anthropic's Claude for Healthcare plugin, the search parameter `_count` sets the number of results per page, and its default is server-defined, often somewhere in the range 10-100. Ten is one value that a server may choose, and the reference's own Python example does default `_count` to 10, but another server can pick a different figure. To request a particular page size, put the parameter in the URL:

```
https://fhir.example.org/Patient?name=Smith&_count=10
```

That request asks for 10 Patient results per page.